**Review of a log-search plan for Claude Models on Google Cloud (Anthropic managed)**

A colleague proposed this mapping of API calls to Google Cloud audit log types and to the lowest predefined IAM role that can make each call:

```
GET  /v1/organizations/external_keys/{external_key_id}   Data Access      roles/claude.viewer
GET  /v1/compliance/review/items/{id}                    Admin Activity   roles/claude.admin
POST /v1/compliance/review/cases/{id}/respond            Admin Activity   roles/claude.user
GET  /v1/organizations/analytics/usage                   Data Access      roles/claude.viewer
```

**Line 1 is wrong twice.** Fetching an encryption key registration is recorded in Admin Activity. Most routes use Data Access, but the key routes do not, and that includes get and list. The role must also change: `externalKeys.get` is held only by `roles/claude.admin`, since Viewer's read permissions apply to workspace resources.

**Line 2 has the right role and the wrong log.** The route returns access to the prompts and responses of flagged messages through `complianceReviewItems.get`, which is Admin-only. As a compliance read, it lands in Data Access logs, which must be turned on because they start out off.

**Line 3 has the right log and the wrong role.** Responding to a Safety Case needs `complianceReviewCases.update`, which User lacks. Note as well that the call closes the case.

**Line 4 needs the Admin role.** `usageAnalytics.list` authorizes it, and no other predefined role includes that permission.

Corrected:

```
GET  /v1/organizations/external_keys/{external_key_id}   Admin Activity   roles/claude.admin
GET  /v1/compliance/review/items/{id}                    Data Access      roles/claude.admin
POST /v1/compliance/review/cases/{id}/respond            Admin Activity   roles/claude.admin
GET  /v1/organizations/analytics/usage                   Data Access      roles/claude.admin
```